**Q: I'm sending page=2 to fetch more project tag keys. That's how paging works here, right?**

No, `page` isn't a page number. On the List Project Tag Keys endpoint (`GET /v1/organizations/apps/project_tag_keys`) of the Claude Admin API, `page` is a string cursor with a maximum length of 1024. Take the `next_page` value from the previous response and pass it as the `page` query parameter. One rule comes with it: the request must use the same `include_archived` value as the request that produced the cursor, or it returns `400`. If your first call set `include_archived=true`, send that again alongside each cursor. Stop when `next_page` is `null`. The Admin API for project tags is in beta for eligible Claude Enterprise organizations.